A data analyst shares Python notebooks with colleagues and keeps pasting her secret key into the first cell, then deleting it before sending. She would like the notebook to run with no key in the code.

The Anthropic Python SDK client locates Claude API credentials on its own, so it can be created with no arguments:

```python
import anthropic
from dotenv import load_dotenv

load_dotenv()
client = anthropic.Anthropic()
```

`anthropic.Anthropic()` finds either of two things: the `ANTHROPIC_API_KEY` environment variable, or a profile created by running `ant auth login`. She needs only one of them. If she prefers a file, she can put `ANTHROPIC_API_KEY` in a `.env` file next to the notebook. The Claude Cookbook OpenTelemetry notebook of October 13, 2026 supports that arrangement by installing `python-dotenv` and calling `load_dotenv()` before creating the client, as shown above.